**When did the Anthropic console get a way to split up Claude deployments, and what was it for?**

That feature is called Workspaces, and Anthropic introduced it in the Anthropic API Console on September 10, 2024. Its stated purpose was to help developers efficiently manage multiple Claude deployments at once. A developer running Claude in several places could, from that date, give each deployment its own Workspace, meaning a unique environment with its own organized resources, access controls, and custom spend and rate limits.